An online cooking school's instructors sometimes show recipe slides from their desktop and sometimes point a second camera at the stove. Hiro, building the school's Windows viewer, wonders whether both kinds of picture should be fitted into the window the same way.

The `ScreenShareManager` example for the Zoom Video SDK, in the Zoom plugin of Anthropic's knowledge-work-plugins repository, chooses the video aspect by share type. The type comes from `getShareType()` on the share action, the object representing one share stream. The default aspect is `ZoomVideoSDKVideoAspect_Original`. For `ZoomVideoSDKShareType_Camera`, a share from a second camera, the example switches to `ZoomVideoSDKVideoAspect_PanAndScan`, noting that a camera share might benefit from pan-and-scan. The chosen value is then passed to `subscribeWithView` when the share starts.

```cpp
ZoomVideoSDKVideoAspect aspect = ZoomVideoSDKVideoAspect_Original;
if (type == ZoomVideoSDKShareType_Camera) {
    // Camera share might benefit from pan-and-scan
    aspect = ZoomVideoSDKVideoAspect_PanAndScan;
}
```